`EnvironmentWorker`, imported from `anthropic.lib.environments` in the Anthropic Python SDK, provides an always-on worker for a self-hosted Claude Managed Agents environment. It takes an `AsyncAnthropic` client opened with the environment key as `auth_token`, plus the environment ID, the key and a working directory. `worker.run()` is started as an asyncio task.

```python
import asyncio
import os
from anthropic import AsyncAnthropic
from anthropic.lib.environments import EnvironmentWorker


async def main() -> None:
    environment_key = os.environ["ANTHROPIC_ENVIRONMENT_KEY"]
    environment_id = os.environ["ANTHROPIC_ENVIRONMENT_ID"]
    async with AsyncAnthropic(auth_token=environment_key) as client:
        worker = EnvironmentWorker(
            client,
            environment_id=environment_id,
            environment_key=environment_key,
            workdir="/workspace",
        )
        task = asyncio.create_task(worker.run())
        await task


asyncio.run(main())
```